**A nonprofit needs its own rules for using AI**

A nonprofit that has begun using AI tools may want written rules that reflect its mission and safeguard the people in its programs. Claude can draft such a document, addressing how data stays private, which uses are appropriate, what staff should do and which ethical questions matter. Since compliance differs by location, a lawyer should check the result ahead of board adoption. Claude Academy walks through this task in about 15 minutes under the title "Generate an AI policy."